Over several months, the maintainer of an open-source library has kept adding notes to her project's CLAUDE.md file and connecting MCP servers to Claude Code, some of them for experiments she has since dropped. She wonders how much of that setup she is paying for each time she types a request, even a small one.

Anthropic's webinar "Maximizing Value from Claude Code" describes a ten-minute cleanup for startup context that goes unused. It begins with one command in Claude Code:

```
/context
```

Running `/context` shows what CLAUDE.md and MCP servers add to every turn. The second step is to cut what doesn't belong. For her, that would be stale notes and the servers left over from abandoned experiments. Because this material is added on every turn, the webinar says the cleanup "pays off in every session after" the ten minutes are spent.